The **Sign out everywhere** action gives Claude Enterprise owners a way to sign out a member without an Admin API key. It sits on the Members page of claude.ai organization settings (https://claude.ai/admin-settings). Its effect mirrors the beta endpoint `POST /v1/organizations/users/{user_id}/sign_out`: the same sessions, trusted devices and OAuth tokens end, and the same push-notification registrations are removed. Owners cannot apply it to themselves. For their own sessions, they use their account settings in claude.ai.